**Q: Let me check my mental model of Claude Managed Agents. Memory is what an agent writes down while it's working, and dreaming is what cleans that up between sessions. Do I have it right?**

A: Yes, that is how Anthropic divides the two. Memory lets each agent capture what it learns as it works. Dreaming is a scheduled process that refines that memory between sessions, pulling shared learnings across agents and keeping the memory up to date. Anthropic presents the pair as one memory system for self-improving agents. As of May 19, 2026, memory was in public beta as part of Managed Agents, while dreaming was in research preview.